# How to initialize the Zoom Video SDK for Windows and join a session

These steps follow the Zoom Video SDK Windows API reference included in the partner-built Zoom plugin, which is part of Anthropic's knowledge-work-plugins repository on GitHub.

**Step 1: Fill in the initialization parameters.** The SDK starts from a `ZoomVideoSDKInitParams` structure. Its `domain` field, of type `const zchar_t*`, is required and takes the value `L"https://zoom.us"`. Set `enableLog` to turn logging on, and use `logFilePrefix` to choose the prefix for log files.

**Step 2: Describe the session.** A `ZoomVideoSDKSessionContext` needs three values: `sessionName`, `userName` and `token`, the last being a JWT token. The `sessionPassword` field is optional.

**Step 3: Decide on the idle timeout.** The default for `sessionIdleTimeoutMins` is 40 minutes, and setting it to 0 means the session never times out. If multiple streams should load automatically, set `autoLoadMutliStream`, typed with exactly that spelling.

**Step 4: Choose the starting media state.** In `videoOption`, a `ZoomVideoSDKVideoOption`, the `localVideoOn` flag starts the user with video on. In `audioOption`, a `ZoomVideoSDKAudioOption`, `connect` connects to audio and `mute` starts the user muted.

In the code below, `jwtToken` stands for a JWT token that the application already holds. The user joins with video on, connected to audio and muted.

```cpp
IZoomVideoSDK* sdk = CreateZoomVideoSDKObj();

ZoomVideoSDKInitParams params;
params.domain = L"https://zoom.us";
params.enableLog = true;
params.logFilePrefix = L"demo";
sdk->initialize(params);

ZoomVideoSDKSessionContext context;
context.sessionName = L"team-room";
context.userName = L"Ana";
context.token = jwtToken;
context.sessionIdleTimeoutMins = 0;   // never time out
context.autoLoadMutliStream = true;
context.videoOption.localVideoOn = true;
context.audioOption.connect = true;
context.audioOption.mute = true;

IZoomVideoSDKSession* session = sdk->joinSession(context);
```